**Decision guide: "hosted on Azure" or "hosted on Anthropic" for Claude in Microsoft Foundry**

Microsoft Foundry offers two ways to run Anthropic's Claude models. One is called "hosted on Azure". The other is called "hosted on Anthropic" and was previously known as the Foundry Preview. Anthropic's guidance at general availability can be applied as three questions.

1. **Does it matter that Claude runs in your Azure environment?** If so, Anthropic recommends hosted on Azure. That option comes with Azure authentication, billing and governance, and with a US data zone. Customers on it can choose where inference is processed, and the US data zone is meant for teams that have data residency requirements.

2. **Do you need the full set of API features?** If so, Anthropic points to hosted on Anthropic.

3. **Is the model you want not yet available on Azure?** This is the second case in which Anthropic recommends hosted on Anthropic.

One consideration is easy to misread. Picking hosted on Azure does not take Anthropic out of the arrangement: on that option, Anthropic still operates the inference and is the data processor.

The differences behind the second and third questions may narrow. Anthropic said it aims, over time, to have feature and model parity between the hosted on Azure offering and the Anthropic-hosted one. That statement is an aim, and it came without a date, so the questions above describe the choice as Anthropic framed it at general availability.